Because being the vendor or the customer changes every playbook position, Anthropic's commercial-legal plugin keeps two sets of contract positions. One set applies when the company buys from third-party vendors or suppliers, in which case the contract is usually the counterparty's paper. The other applies when the company sells its own products or services, usually on its own paper. These are called the purchasing-side and sales-side playbooks. The team's practice profile, written by the cold-start-interview skill, marks which is in use through its "Active side" field: sales, purchasing or both.